A backend programmer looks after two repositories, a web service written in Go and a command-line tool written in Rust. He would like the code Claude Code writes in each one to follow that language's standard formatting without his having to ask.

The claude-code-setup plugin's claude-automation-recommender skill answers this with hooks, commands that run automatically in response to Claude Code events. Its quick reference recommends a gofmt-on-Edit hook for a Go project and a rustfmt-on-Edit hook for a Rust project. The skill recognizes the Go project by its `go.mod` file and the Rust project by its `Cargo.toml` file. In both cases the recommendation is a PostToolUse hook that runs the formatter, and the stated value is standard Go or standard Rust formatting. The skill doesn't modify files; the hook configuration itself belongs in `.claude/settings.json`.